Shadow AI, the use of AI tools by employees without oversight from their security team, calls for a sandbox environment where staff can test, according to one view recorded in Anthropic's case study on Cyera. The argument is that refusing AI does not stop its use: "You end up with people that use AI on their own, completely outside their company's network." The speaker, who also said that saying no to AI is not a strategy, was Cyera's Principal Technologist for Applied AI, Joe Tustin.